**Q: I thought a tool-using chatbot did one tool call and then got the final answer. Is that how the Ruby MCP client tutorial works?**

It goes further than a single call. The `process_query` method in the Ruby Model Context Protocol (MCP) client tutorial runs a loop, and each turn does three things:

1. It runs every tool that Claude asked for in that turn.
2. It sends all of those results back in one message.
3. It calls Claude again with the tools still attached, so further tool requests are possible.

The loop ends in one of two ways: Claude answers without a tool call, or the cap set by the constant `MAX_TOOL_TURNS` is reached. The tutorial sets `MAX_TOOL_TURNS = 10`.